**Should I ban shorthand everywhere to get readable overnight summaries?**

*Planning to tell Claude Fable 5 "never abbreviate, and keep it short". Good?*

Both halves need adjusting. The recommended style addendum for Claude Fable 5 permits terse shorthand between tool calls and sets its rules for the final summary. That summary should re-ground a reader who saw none of the work: the outcome comes first, followed by the one or two things needed from the user.

Ask for complete sentences and spelled-out terms, with no arrow chains, hyphen-stacked compounds or labels invented along the way. Every file, commit, flag or other identifier gets its own plain-language clause. On length, the addendum puts clarity ahead of brevity:

```text
If you have to choose between short and clear, choose clear.
```